**Worked example: "Who owns the Snowflake account?"**

This walkthrough follows the instructions that the account-research skill of the Common Room plugin gives Claude for one short question.

*Classifying the request.* The skill recognizes five interaction patterns: full overview, targeted question, sparse or missing data, combined reasoning, and buying committee. An ownership question is a targeted question, so Claude should fetch only the relevant properties and reply in 1–3 sentences. "Tell me about Datadog" would be a full overview, calling for the full property set and a briefing. "Is Stripe a good fit?" would be combined reasoning, where data is fetched and then reasoned over.

*Finding the record.* The user gave a name, so Claude looks for the Organization, Common Room's company record, by `companyName`; a domain would be matched on `companyWebsite`. The search spans the entire workspace, not only the user's own segments ("My Segments"), and the answer mentions it if the account lies outside them. An exact match is tried first. Should only a partial match turn up, Claude confirms it with the user before going further.

*Choosing properties.* A call to commonroom_get_catalog shows which Organization properties exist in this workspace. Two matter for ownership. `profiles` holds linked CRM records, and `cf_*` fields hold CRM and other custom fields such as owner, stage and ARR. The ID of the owner field is found with objectType `CustomField`.

*Fetching and answering.* Claude calls commonroom_list_objects with `properties` limited to `profiles` and the owner `cf_*` field, then answers in a few sentences without writing a brief.